**Briefing: keeping a Zoom Layers API app efficient and resilient**

This briefing is for teams building layouts or overlays with the Layers API of the Zoom Apps SDK. It draws on the Layers API reference in the Zoom plugin in anthropics/knowledge-work-plugins.

**Performance.** The reference offers seven tips. Animations should use `requestAnimationFrame`. Draw calls should be minimized, with updates batched when possible. A complex background should be pre-rendered to a single canvas ImageData. Values of `zIndex`, the stacking order, should stay low, in the 0–10 range. Unused elements should be cleared to free resources. The app should be tested on lower-end hardware. Full-screen images call for tiling the screen because of the HiDPI limitation: `drawImage()` does not directly support HiDPI image sizes.

**Redraw trigger.** The `onMyMediaChange` event fires when the user switches cameras or uses the "Original ratio" or "HD" toggle. It supplies the source video's device-pixel dimensions in `event.media.video.width` and `event.media.video.height`, and the app can redraw its layout if the change requires it.

**Early failures.** Camera Mode depends on CEF (Chromium Embedded Framework), which may not be initialized when the first draw call is made. The reference's fallback is exponential backoff:

```javascript
async function drawWithRetry(drawFn, maxRetries = 5) {
  for (let i = 0; i < maxRetries; i++) {
    try {
      await drawFn();
      return;
    } catch (error) {
      if (i === maxRetries - 1) throw error;
      await new Promise(r => setTimeout(r, 200 * Math.pow(2, i)));
    }
  }
}
```

With the default of five attempts, the pauses are 200, 400, 800 and 1600 milliseconds, and a fifth failure rethrows the error to the caller.